**Is there a way to build interactive training courses from inside Claude? I saw something called Articulate mentioned.**

Yes. Articulate is a plugin listed in the Claude marketplace, and it connects Claude to Articulate. Its listing describes its purpose in one line: "Build interactive training right from Claude." In practice, the work starts in Claude, where you describe the training you are creating, and an outline is then created for you in Articulate. The marketplace page for the Articulate plugin has an "Add to Claude" link for adding it.